**My project's MCP servers are being ignored since I signed in to my company's organization from Claude Code. The config hasn't changed. Why?**

One possible cause is a field in the Enterprise Admin Console. If your admin filled in **Allowed plugin MCP servers** on the **Connectors** page, under **Organization settings > Desktop 3P**, Claude Code ignores the MCP (Model Context Protocol) servers that developers or their projects set up themselves. The value may have been saved for Claude Desktop, but Claude Code follows this field too while you're signed in to the organization. Editing your own settings files won't help, because they can't override console settings. Ask your admin whether that field is filled in.